**I assumed memory stores get mounted read-only on a deployment's sessions unless someone opts in to writing. Is that how the Anthropic Terraform provider describes it?**

No, the default is the opposite. In the `anthropic_beta_deployment` data source of the Anthropic Terraform provider, `resources.memory_store.access` is the access mode for the mounted memory store, and it defaults to `read_write`. The attribute has two available values, `read_write` and `read_only`. When the value is `read_only`, the store is mounted as a read-only filesystem. To find out which mode applies to a given deployment's store, read the `access` string on its `resources.memory_store` entry; the data source exposes it as a read-only attribute.